A fashion brand tags its Claude Tag conversations by product line so designers can find past discussions. The tagger greys out anything inside `<system-note>` or `<session-context>` as "written by the system" and skips it. A designer then pastes those tags into a message, and his text vanishes from search.

Anthropic does use these XML-style tags for text it adds to `user` messages in Claude Tag and the new projects experience: `<system-note>` for notes to Claude, `<session-context nonce="...">` for session instructions and context. Nothing stops a person from typing the same tags, though, so in a transcript from the Compliance API (Claude Enterprise only) they don't establish the author. Feed the whole `text` block to any scan or review, enclosed text included, and remove the authorship label that depends on tags alone.